Users of a language tutoring app report blank speech bubbles while the tutor, built on `claude-sonnet-5-6`, looks up vocabulary. The developer already set thinking `display` to `"updates"` with the `thinking-display-updates-2026-08-18` beta, so she expected text in every note.

The bubbles come from `thinking` blocks without text. A progress update, the short note Claude writes in a `thinking` block before a tool call, can be empty with any `display` value. Choosing `"updates"`, `"summarized"` or `"titles"` doesn't guarantee text. An empty block can look like this:

```json
{ "type": "thinking", "thinking": "", "signature": "Es8CCkYICxIM..." }
```

The fix belongs in the rendering code. The app should check the `thinking` field first and show nothing when it is empty, creating a bubble only for blocks that have text. Progress updates are in beta.